Redeeming a fallback credit on a Messages API request does not work from code inside a `limited` Claude Managed Agents sandbox. A developer can either run that request outside the sandbox or, after the rejection, retry with the credit left off. Outside best-effort mode, the failure is recognizable as a 400 status with `cannot be redeemed from a sandbox with restricted network access; retry without it` somewhere in the message. Managed Agents is in beta, with the header `managed-agents-2026-04-01`.